**Troubleshooting: missing or limited features in a Claude Code Desktop WSL session**

A WSL session is a Claude Code Desktop session that runs inside a WSL 2 distribution on Windows. Some Desktop features can be absent or reduced there.

**Symptom: there is no integrated terminal, no connectors, or neither.**
A WSL session may lack one or both. Searching the settings won't help, because neither feature can be turned on for a WSL session there. If you use Desktop with a Claude account, update Desktop.

**Symptom: Connectors is grayed out in the + menu, and you use a third-party provider.**
The cause is the app version. Before Claude Desktop v7.37095.0, the **Connectors** entry is grayed out in WSL sessions for third-party provider users. From v7.37095.0 on, you can use it. On an earlier version, the fix depends on your installation:

- Select **Help > Check for Updates…**.
- If that menu item isn't there, ask your administrator to update Desktop.
- If Desktop was installed from the Microsoft Store, update it in the Store.

**Symptom: the file pane shows a file but won't let you change it.**
The pane may be view-only in a WSL session. Describe the change in the prompt and ask Claude to edit the file.

**Symptom: you can't attach a file that isn't an image.**
Open the **+** menu and read its label. When it shows **Add image** in place of **Add files or photos**, images are the only attachments you can add.